With no way for a person to approve a tool call from Slack, an `always_ask` tool would leave the session idle with `stop_reason: requires_action`. The Slack bridge for Claude Managed Agents in anthropics/claude-quickstarts therefore lets tools run without asking. That choice is meant to be revisited once approvals exist: after adding a flow such as a Slack button sending `user.tool_confirmation`, risky tools should return to `always_ask`. Until then the toolset carries `permission_policy: {type: always_allow}`, set in `agents/slack-assistant.md`.